**Replying to tool use `sevt_abc123`**

An agent has called a custom order-status tool, and the tool use has the ID `sevt_abc123`. The application looks up the order and must now send the answer so that it is tied to that particular call. In the beta Claude Managed Agents API, it copies the ID into `custom_tool_use_id`, wraps the output in a text block under `content`, sets `is_error` to `false`, and labels the whole event `user.custom_tool_result`.

```json
{
  "type": "user.custom_tool_result",
  "custom_tool_use_id": "sevt_abc123",
  "content": [{ "type": "text", "text": "Order shipped" }],
  "is_error": false
}
```